Calling the Messages API directly and using Claude through Apple's Foundation Models framework are jobs for different tools. The first, in another language, belongs to the Client SDKs. The second belongs to a Swift package whose public surface holds only a provider conformance and its configuration and reporting types, for example `ClaudeServerToolActivity`, `ClaudeServerTool`, `AuthMode`, `ClaudeModel` and `ClaudeLanguageModel`. That package, still in beta, is Claude for Foundation Models, and it is no general-purpose Messages API client.